`APIKeyType` gives the type of an API key in the Claude API's organization API key reference. It takes one of four string values:

```
APIKeyType = "legacy_admin" or "legacy_workspace" or "service_account" or "user"
```

Two of the values, `"legacy_admin"` and `"legacy_workspace"`, begin with `legacy_`. The other two are `"service_account"` and `"user"`.